Elena teaches high school chemistry and pays for Claude Pro to help plan lessons. She has opinions about what works and what frustrates her, and she wonders whether answering a set of research questions from Anthropic would serve any purpose. Those questions would come from Anthropic Interviewer, a research survey tool powered by Claude that carries out detailed user research interviews automatically and at scale. One stated use of the responses is that they let Anthropic understand the wants and needs of its users. If Elena describes in an interview what she hopes for from Claude and where it falls short for her, she is supplying that kind of information. The tool runs on her Pro plan, as well as on Claude Free and Max, but not currently on commercial products such as Claude for Work.